# How to test a change to adaptive thinking before release

With adaptive thinking, Claude determines for each request whether to think and for how long. You influence that choice through the effort setting or through prompt wording, and either kind of change should be measured before it reaches users.

**1. Collect a sample.** Take requests from real traffic. A single response says little, because the decision to think starts over on every request.

**2. Run the sample twice.** Send the same requests once with the change and once without it.

**3. Record the thinking count.** Each Messages API response reports it in the usage object, at `usage.output_tokens_details.thinking_tokens`:

```json
{
  "usage": {
    "output_tokens": 505,
    "output_tokens_details": {
      "thinking_tokens": 163
    }
  }
}
```

This response reports 505 output tokens and 163 thinking tokens. Following `thinking_tokens` over the whole sample shows what the change did.

**4. Compare four measures.** Look at how often Claude thinks, output tokens, latency, and answer quality.

**5. Read the quality results closely if you reduced thinking.** A request for less thinking can make answers worse on tasks that depend on reasoning, so a latency gain alone doesn't justify the change.

**6. Pick the next lever.** Try effort before wording. Effort levels are calibrated, whereas a prompt's effect is sensitive to the exact words in it. When a prompt line changes nothing in your comparison, rewrite it more directly and repeat the run.